Anthropic's Claude product overview page describes how delegated work is started and controlled. It says users can "Hand off tasks on the go or on a schedule, steer from anywhere, and edit anything before it goes out." The page also invites readers to browse connectors, which link Claude to the tools they already use, and to see how people collaborate with Claude.